**How do I tell Claude which display modes my MCP App's UI can handle?**

Declare them in the script of the view, which is one rendered instance of your MCP App's UI in Claude. Pass the list as `availableDisplayModes` in the second argument of the MCP Apps SDK `App` constructor. The mode `inline` means the view is in the conversation, and `fullscreen` covers both the side panel and full screen. If your view works in both modes, list both, as this TypeScript does:

```ts
import { App } from "@modelcontextprotocol/ext-apps";

const app = new App(
  { name: "example-app", version: "1.0.0" },
  { availableDisplayModes: ["inline", "fullscreen"] }
);
```

Use only values that the SDK defines. An undefined value such as `sidebar` keeps the view from starting.